**Q: For a capacity spreadsheet, which fields do I need to fully describe a Claude API Priority Tier commitment?**

Four columns cover it. Priority Tier is the service tier whose requests the Claude API handles ahead of all others, and a commitment to it is defined by:

1. An input allowance, measured in tokens per minute
2. An output allowance, also in tokens per minute
3. A duration: 1, 3, 6, or 12 months
4. One specific model version

Keep input and output in separate columns, because each has its own number. Your sheet will only record contracts already in place: service tiers are legacy, Anthropic has stopped selling these commitments, and current holders can use them through the contract end date.